The blocked-by-policy message is what a user sees when Inference hooks deny a request in a Claude Enterprise organization. It has two parts in a fixed order. First comes the per-request `deny_reason` from the AI security server's verdict, then a standing message that administrators configure, such as who to contact or where to request an exception. With no configured message, a built-in default directs the user to contact the administrators. Every denial is also recorded in the organization's Activity Feed.